Kenji's release script uploads his game studio's localization instructions to Claude and writes a line to the build log. He wants that line to say which revision is currently the newest, and he has added a branch for the case where a freshly uploaded package has no revision yet.

The field he needs is `latest_version_id` on the `BetaSkill` object that the Claude API's Create Skill endpoint (`POST /v1/skills`, in beta) returns. It holds the ID of the Skill's newest Skill Version, and that is the version a `latest` reference resolves to. Logging it tells Kenji exactly what `latest` points at when the response is produced. His empty-case branch can go: `latest_version_id` is always set, because a Skill holds at least one version, even right after it is created.